# How to hand a reading list to a Managed Agents session

Suppose you want an agent on Claude Managed Agents (beta, header `managed-agents-2026-04-01`) to summarize five vendor documentation pages. The built-in `web_fetch` tool opens a URL only after that URL has appeared in the session through an accepted source, so where you put the list matters.

1. **Write the addresses in the text of a user message.** This is the fix whenever the agent needs a URL the session has not seen. End-user text that you relay in a user message counts too, and so does the description of a `user.define_outcome` event.
2. **Do not attach the list as a file.** A URL inside a file attached to a user message does not count.
3. **Do not rely on setup text.** URLs in the system prompt or in the agent's configuration are not accepted, and that includes the entries in the tool's `allowed_domains` list.
4. **Do not expect the agent to produce the addresses itself.** Claude's own output, the output of `bash` or another sandbox tool, and MCP tool results are all excluded.
5. **Spell out each address.** A form without the scheme, such as `example.com/docs`, can count.

During the session, three more sources can add URLs:

- the address of a web search result;
- the text of a page `web_fetch` returned earlier, if the page is not a PDF and shows the full URL;
- the result text of a custom tool (one your application runs) that Claude called directly, unless the result carries `is_error: true`.

Following links from a fetched page is less dependable than sending addresses. When a link displays words such as "Contact support" in place of its URL, `web_fetch` cannot always open it, so add that address to your message.